A product manager drafting next year's plan for an AI feature is looking for guidance from someone who has run models in production. Eli Rozen, Co-founder and CTO of the cyber defense startup Vega, gave three pieces of advice in the company's Claude customer case study: "Choose the right model for each task instead of defaulting to the largest model." He continued: "Rigorously measure quality in production, and build durable platform capabilities that outlast any single foundation model."

The case study also stated what Vega was shipping next: agentic search, which lets AI agents execute complete multi-step threat hunts across an organization's entire security environment. It was described as the company's next step, and the case study reported no results for it.